**Stopping the orchestrator during the egress rule switch**

The orchestrator, which starts on-demand Claude Code self-hosted runners, is the first thing to stop when you switch to the egress rule for the self-hosted Agent Proxy (public beta). Stopping it keeps more runners from starting. After any test runner passes its check, stop the existing runners, which interrupts their sessions. Include each runner and orchestrator in the environment that lacks the proxy's address, because any runner in the environment can take a session. Start replacements only under the rule.